**My manager wants a short case for upgrading from Claude Opus 4.5 to Claude Opus 5.6. What do we gain on paper?**

Four specifications improve:

- **Base price:** input falls from $5 to $4 per million tokens, and output falls from $25 to $20.
- **Context window:** it grows fivefold, from 200K tokens to 1M tokens.
- **Max output:** the synchronous Messages API limit doubles from 64K to 128K tokens.
- **Reliable knowledge cutoff:** it advances from May 2025 to October 2026. This is the date through which a model's knowledge is most extensive and reliable.

The move is also required eventually. Claude Opus 4.5 is deprecated, retires on January 22, 2027, and has Claude Opus 5.6 as its recommended replacement.